When a workflow job that calls Claude in anthropics/claude-agent-sdk-python needs to reach a new host, that host goes on an allow list, following the header at the top of the list's file. Hosts that are neither listed nor allowed by default by GitHub's firewall get blocked because the file sets `mode: enforce`, a value the repository's CLAUDE.md says must stay. The allow list is stored at `.github/egress-firewall.yaml`.